# Worked example: a past date sent to an MCP `book_flight` tool

This example, drawn from Model Context Protocol (MCP) proposal SEP-1303 (created 2025-08-05, now Final and historical), follows one `tools/call` from rejection to recovery.

**Step 1: the server's rule.** The tool checks `departureDate` in TypeScript with `zod`:

```typescript
departureDate: z.string()
  .regex(/^\d{2}\/\d{2}\/\d{4}$/, "date must be in dd/mm/yyyy format")
  .superRefine((dateStr, ctx) => {
    const date = parseDateFr(dateStr);
    if (date.getTime() < Date.now()) {
      ctx.addIssue({
        code: z.ZodIssueCode.custom,
        message:
          "Dates must be in the future. Current date is " +
          formatDateFr(new Date()),
      });
    }
    return true;
  })
  .describe("Departure date in dd/mm/yyyy format");
```

**Step 2: the call.** On 08/08/2025 the model sends `departureDate: "12/12/2024"`. The value fits dd/mm/yyyy, the one rule that the input JSON schema can describe. "In the future" is a programmatic condition beyond JSON schema, so the server still refuses the date. SEP-1303 reported this pattern in Cursor, which typically chose 2024 when given just a day and month or a relative date, then sent the identical request 3 times with no explanation of the failure.

**Step 3: the reply.** SEP-1303 proposes returning such a failure as a Tool Execution Error rather than a Protocol Error (a JSON-RPC error). The tool result carries `isError: true` and the text "Dates must be in the future. Current date is 08/08/2025", which enters the model's context window.

**Step 4: the retry.** In the proposal's example the model corrects itself with no human help and sends `departureDate: "12/12/2025"`.

The sequence shows the four benefits SEP-1303 claims: higher task completion rates, a better user experience with fewer failures and quicker results, use of LLMs' skill at reading error messages, and fewer API calls from correcting on the first error.